A batch action is a turn in which Claude returns several member tool calls of the computer use tool or the browser use tool. On the Claude API, such a batch must be executed sequentially, in the order the calls appear, and execution must stop at the first failure. This is mandatory for these two tools. Each call left unrun is answered with a `tool_result` carrying `is_error: true`, and each tool defines the exact text to return for skipped calls.